A sales operations analyst has inherited a colleague's Calendly setup, which includes some intake forms. He wants to know which ones exist and to look at one of them, and he asks whether Claude can help.

If these are what Calendly calls routing forms, two tools in the Calendly listing in the Claude marketplace apply:

```
routing_forms-list_routing_forms
routing_forms-get_routing_form
```

As named, the first lists routing forms and the second gets a single routing form, which mirrors his two steps of surveying the forms and then opening one. Both use the prefix `routing_forms-`, and the names differ in number: the list tool ends in the plural `routing_forms`, while the get tool ends in the singular `routing_form`. He starts by selecting "Add to Claude" on the Calendly listing.